# Onboarding conversation: subagents versus workflow runs in Claude Managed Agents

*Two engineers discuss multiagent orchestration, a beta feature of Claude Managed Agents.*

**New hire:** Both subagents and dynamic workflows hand work to other agents. What separates them?

**Lead:** Ask what is steering. With subagents, the agent assigns each task, reads the report that comes back and determines the next move. With a dynamic workflow, Claude writes a program, and the program orchestrates the agents without Claude's direct involvement. Context and results move from one agent to another programmatically.

**New hire:** Then is the main thread stuck until the program ends?

**Lead:** It isn't. The run happens in the background, so the main session thread can keep talking with the user. It can also look in on one running workflow, or several, and report how far along they are.

**New hire:** Suppose one agent's result looks thin. Can the main agent ask it a second question?

**Lead:** Only if that agent is a subagent. A subagent's thread stays available for follow-up messages until we archive it. The agent can't message the threads of a workflow run, and the server archives every one of them by the end of the run.

**New hire:** Which of us chooses between the two, me or the agent?

**Lead:** The decision is shared. You settle which approaches the agent has available, and you can confine it to agents that you list. The agent determines when to use what you allowed. To guide that choice, write in its system prompt when a workflow run is appropriate.